Getting to `platform.claude.com` for a Claude Platform on AWS organization begins in the AWS Console, which issues a JSON Web Token (JWT) and redirects your browser to the Claude Console. The redirect happens when you pick **Developer** or **Admin** on the service page and click **Sign in**. Access is federated through AWS IAM, so one thing must be in place beforehand: you need to have assumed an IAM role that carries the `aws-external-anthropic:AssumeConsole` permission.